**Q: I saw Clutch.co in the Claude marketplace. What is it actually for?**

Clutch.co has a listing in the Claude marketplace, and its purpose is B2B service-provider discovery, meaning the search for another business to do work for yours. The listing describes Clutch as bringing that search into Claude. Its tagline names three steps: "Find agencies, get quotes, and hire a trusted company for your next project." A team that needs an outside firm for a project is the kind of user the listing addresses, and the page offers an "Add to Claude" link for connecting Clutch.